Raising customer service "to truly human quality," as opposed to only automating it, is how one Intercom executive characterized the company's work with Claude, which powers its customer support AI agent Fin. In his words, Intercom is "not just automating customer service." The same executive said the company builds product "at the very boundary of what's possible." Both remarks, published in the Claude customer case study on Intercom, came from Fergal Reid, Intercom's VP of AI.